**Q: I have several MCP servers hooked up to Claude Code. I heard each one dumps all its tool definitions into memory up front. Is that true, and should I disable some?**

Not by default. A connected MCP server loads only its tool names and instructions into the context, which is Claude's finite working memory in Claude Code. Claude loads a tool's full details when it needs that tool.

The cost is not zero, though, because each server still takes some space. If you have servers configured for things unrelated to the project you are working on, consider turning them off. The `/context` command shows your context size and the categories taking up the most space.